Postiz is a social media automation plugin for Claude Code. It was made by Nevo David and is listed in the plugin marketplace on claude.com. With it, a user can schedule posts, manage integrations (connected social media accounts), upload media and track analytics, all from within Claude Code. The marketplace listing puts its coverage at 28+ platforms and summarizes it as a "Social media automation CLI", where CLI means command-line interface.